**Q: We have years of archived tissue with only H&E slides. I assume Strand AI's Lattice would still need us to cut new sections and run another stain first?**

According to Strand AI's listing in the Claude marketplace, it would not. The listing says Lattice, the first capability of the Strand AI connector for Claude, lets teams "recover spatial proteomics from archival tissue without extra staining or sample consumption." Lattice works from routine H&E histology slides and predicts protein-marker channels from them, so by Strand AI's account no further stain is applied and no additional tissue is used up. The slides you upload must be de-identified, and the results are for research use only, not clinical or diagnostic procedures.